**`BetaManagedAgentsBedrockSessionEvent` and its `type`**

`BetaManagedAgentsBedrockSessionEvent` is the union type for all event types in a session in the beta Managed Agents API on Amazon Bedrock. Its companion, `BetaManagedAgentsBedrockSessionEventType`, is the `type` of a session event. Values of that type include `user.message`, `user.interrupt` and `user.tool_confirmation`.

```
BetaManagedAgentsBedrockSessionEventType =
  "user.message" or "user.interrupt"
  or "user.tool_confirmation" or 33 more
```